**Am I right that the CDK stack in the long-horizon coding agent demo let the agent send CloudWatch metrics but not logs?**

Yes. LEARNINGS.md in `anthropics/riv2025-long-horizon-coding-agent-demo` reports that the CDK-generated `AgentCoreCloudWatchPolicy` allowed only `cloudwatch:PutMetricData` and included no `logs:*` permissions. The OTEL exporter, the component configured to write to CloudWatch Logs, silently failed to create the log group or write events.

The document describes the agent as running "completely blind" in this state. Any error inside the container was completely invisible, and that made every subsequent debugging step much harder. One example: `InvokeModel` calls were failing with access denied during the first session, and no error ever appeared.